**Writing a state machine for subagent threads in Claude Managed Agents. Which events move a thread between states?**

Three status events cover it, and they surface on the primary thread, the session-level stream of this beta API:

- `session.thread_status_running`: the thread started activity.
- `session.thread_status_idle`: the thread's agent is awaiting input. The event includes a `stop_reason` explaining why the agent stopped, such as `requires_action` when it needs something from your client.
- `session.thread_status_terminated`: the thread accepts no further input.

Don't map the third one straight to an error state. An unrecoverable error is one possible cause, but archiving a thread terminates it too, and an advisor thread terminates when its consultation ends.